Before her skincare label starts working with promoters on TikTok Shop, Amara, the founder, wants to confirm what plan her account is on, whether setup is finished, and how the partner side gets switched on.

The AfterShip Channels for TikTok Shop plugin for Claude lists tools whose names match those questions. Three are status and plan tools: `check-billing-plan`, `check-onboarding-status` and `check-affiliate-plan`. Three more are affiliate tools, where affiliate refers to promotion through creators and influencers: `enable-affiliate-store`, `get-affiliate-skill` and `get-affiliate-listings`. Billing and affiliate plans appear as separate checks, so Amara's question about her plan touches two tools. All six belong to the plugin's list in the Claude marketplace, whose description says that it brings multi-channel commerce and affiliate operations into Claude.